A startup founder has written a job description for her first customer support lead, and it names fifteen desirable qualities. She cannot test them all in an interview and wants to know how many to focus on.

The interview-prep skill, part of the human-resources plugin in Anthropic's GitHub repository anthropics/knowledge-work-plugins, tells Claude to define 4-6 key competencies for a role. A competency is an area of ability on which candidates are assessed, and the skill gives four examples: technical skills, communication, leadership and problem-solving.

This list matters because other parts of the skill's interview plan are built on it. The question bank supplies questions for each competency, and the scorecard rates each one. When the founder asks Claude for an "interview plan for" the support lead, the skill directs it to define between four and six competencies for that job.